A recipe-site content agent asked permission for an action just as its Ruby worker restarted. The worker rejoined the session, skipped everything already in the history, and now sits waiting while nothing happens.

Reconnecting to a Claude Managed Agents session does not settle paused tool calls. Each still needs a `user.tool_confirmation`, including one that appears only in the listed history. While paging through `client.beta.sessions.events.list(session.id).auto_paging_each`, look for `:"agent.tool_use"` or `:"agent.mcp_tool_use"` events with `evaluated_permission == :ask` that have no confirmation and no result. Answer each one with the Ruby SDK:

```ruby
client.beta.sessions.events.send_(
  session.id,
  events: [{
    type: "user.tool_confirmation",
    tool_use_id: past.id,
    result: "deny" # or "allow"
  }]
)
```

Here `past` is the unanswered event from the history. Ask a person or apply your own rule to choose the result, and deny when the run is unattended.